**Trimming a results table before storing Claude completions**

A team keeps every OpenAI chat completion in a database table with one column per response field. Now it plans to add rows from Claude, called with the OpenAI SDK through the Claude API's compatibility layer (the OpenAI client with its base URL set to `https://api.anthropic.com/v1/`, primarily meant for evaluating models). These steps adapt the schema.

1. **Keep the identity columns as they are.** The layer fully supports `id`, `object`, `created` and `model` at the top level of the response, so these columns fill normally.

2. **Keep the three token totals.** `usage.prompt_tokens`, `usage.completion_tokens` and `usage.total_tokens` all have full support, and reports that sum them continue to work.

3. **Make the token breakdown columns optional.** Anything derived from `usage.prompt_tokens_details` or `usage.completion_tokens_details` stays blank for Claude rows, as both fields are always empty.

4. **Do the same for three OpenAI-specific fields.** Responses never populate `logprobs`, `service_tier` or `system_fingerprint`. Remove constraints that require a value, and revise any query that groups or filters on these columns.

5. **Fill the request ID column from the right header.** The native Claude API header `request-id` is replaced in this layer: the Claude API request ID arrives in `x-request-id`, which is fully supported. An importer written for OpenAI's header name is already looking in the correct place, while one borrowed from native Claude API code must switch names. Store the header value in its own column, alongside the `id` from the response body.

After the migration, run one request and confirm that the columns from steps 1, 2 and 5 hold values.